Individual Code of Conduct incidents in the Model Context Protocol (MCP) community are not handled by the Governance Working Group, but trends could still shape its policy revisions. The group hopes to get an aggregated, anonymised trend report from the formalised body that handles Code of Conduct matters. Its charter lists this outcome apart from the six-month and twelve-month criteria, as a stretch item that is followed without being a condition of success.